An operations engineer at a ski resort operator needs a runbook for silencing Claude everywhere in Slack except six approved channels. Those six must have Claude turned on beforehand, since the procedure turns Claude off in channels that are in use. It also turns Claude off in group direct messages and might affect an approved channel shared across an Enterprise Grid.

For Claude Tag, the procedure runs once:

1. An organization owner turns off Claude Tag read-only mode, if it is on.
2. The owner turns off the default, **Enable Claude Tag in Slack**, in claude.ai.
3. The owner turns read-only mode on, which stops people from turning Claude on by hand but doesn't block API requests.
4. The engineer audits every channel and workspace with the Claude Tag API (beta, Claude Enterprise only), clearing `enabled` on each workspace and unapproved channel that stores `true`.